"Did this go through because the tool is always permitted, or because the server looked at it?" asks the owner of a brewery whose agent updates batch records. The log stores only the word "allow," which cannot answer her.

Claude Managed Agents (beta) puts the answer in a second field on tool-use events such as `agent.tool_use`. Beside `evaluated_permission`, which holds the outcome, the `evaluation` object has a `type` naming the resolved permission policy that produced it:

- `{"type": "always_allow"}` accompanies `"allow"`: the policy let the call run.
- `{"type": "always_ask"}` accompanies `"ask"`: the call paused for approval.
- `"type": "auto"` means the server evaluated the call, and a nested `evaluated_permission` records its determination.

An allowed call under `auto` has this `evaluation`:

```json
{"type": "auto", "evaluated_permission": {"type": "allow"}}
```

The nested `type` repeats the event's top-level outcome, so either field gives the same reading. Logging `evaluation.type` settles the owner's question.